**Q: My boss keeps asking which assumptions actually move our valuation. Could the `creating-financial-models` skill in Anthropic's cookbooks help me answer that, and what would I hand over and get back?**

That question is the job of the skill's sensitivity analysis, which tests how key assumptions affect valuation and identifies the critical value drivers. It takes three inputs: a base case model, the variable ranges to test and the key metrics to track. In return, `creating-financial-models` produces sensitivity tables showing value ranges, a tornado chart that ranks the key drivers by sensitivity, break-even analysis and charts showing relationships. An example request given in the skill is "Create sensitivity analysis showing impact of growth rate and WACC on valuation", where WACC is the weighted average cost of capital.